Buying Claude through AWS Marketplace does not always mean having the API platform called Claude Platform on AWS. If the purchase is a chat plan managed at claude.ai, with different account and migration behavior, it is Claude Enterprise procured through AWS Marketplace. If Anthropic itself bills for the first-party Claude API or claude.ai plans, with management in the Claude Console and at claude.ai, the offering is a direct Anthropic account.